**Q: How is the inventory-planner skill supposed to keep vendor emails from sounding like a bot wrote them?**

It has Claude read a shared voice profile before writing. In Anthropic's Small Business plugin, the inventory-planner skill's reference on purchase orders and vendor emails, `po_drafting.md`, points to that profile at this relative path:

```
../../../shared/voice-profile.md
```

The skill explains why the step comes first: vendor emails go out under the owner's name to people with whom the owner has real relationships, and a message that sounds like software damages that. In the same spirit, it tells Claude to leave out any pleasantry the owner would not actually write.